Friday's release of a home-renovation estimator is meant to end a class of errors for good: the code will only append to a conversation, and a cleaned-up prompt and tool list go with it. Many homeowners have estimates half finished.

Those open chats are at risk from the release itself. Under preserved thinking on the Claude API, the prefix check requires that what precedes a replayed `thinking` block is unchanged. A release that changes `system` or `tools` is a change in conversations already running, and the fix that makes code append-only can be one too.

The new `system` and `tools` go to new conversations. Running ones keep those of their last successful request. Two things still reach running conversations: safety changes, appended as a `tool_removal` block or system message, and removal of secrets, injected text or personal data that must be deleted, with all thinking blocks deleted.